Nadia is a QA tester handed a new service that processes Zoom meeting media. Her job is to confirm that it takes in media only at the right time, and she would like to test that with fake traffic rather than real calls.

The RTMS 5-Minute Preflight Runbook, in the partner-built Zoom plugin of anthropics/knowledge-work-plugins, lists what mock or media probes of a Zoom RTMS pipeline should show. RTMS is backend-first media ingestion, and its processing starts only after a lifecycle start event such as `meeting.rtms_started`. Three behaviors are expected. Media sent before the start event is rejected. The start event makes the pipeline active. Media sent after the start is accepted.

Nadia's test follows that order: send media and expect rejection, send the start event and expect an active pipeline, then send media again and expect acceptance.